**Previewing generated markup without trusting it**

An app under evaluation might return a web page for one case and an SVG icon for another. Neither is pasted into the document of a hand-built results page in the `claude-api` skill's eval workflow. The SVG is shown as an image element, `<img>`, and in no other form. The web page is attribute-escaped and goes into a sandboxed frame that has been granted no `allow-` flag:

```html
<iframe sandbox="" srcdoc="&lt;p&gt;Hello&lt;/p&gt;"></iframe>
```

The elements involved are `<iframe>`, with `sandbox` and `srcdoc`, and `<img>`.